**Repo for MCP tool annotation work**

*Where's the GitHub repo for the Tool Annotations IG?*

The MCP Tool Annotations Interest Group (IG) uses the experimental repository `modelcontextprotocol/experimental-ext-tool-annotations`, found at https://github.com/modelcontextprotocol/experimental-ext-tool-annotations.

Implementation work, such as building SDK features or reference implementations, may be explored in that repo. The charter still lists such work as out of scope, because it isn't the group's primary purpose. The group exists to gather use cases, evaluate existing and proposed tool annotations for the Model Context Protocol, and write recommendations. Those recommendations aren't binding, and changes to the specification are made through the SEP process.